A developer who has settled on a collaborative-support workflow with Zoom still needs implementation detail, such as how to build co-browsing in the browser, add annotation tools, mask private fields, offer remote assist or share a session by PIN. In Anthropic's knowledge-work-plugins repository on GitHub, the partner-built Zoom plugin for Claude covers this stage with background material on web development with the Zoom Cobrowse SDK. That reference skill is named zoom-cobrowse-sdk, and it is intended for use after the routing step.